When a print shop first set up its books, the owner created a pretend customer to try things out, and he also bills one of his own departments internally. He doesn't want a payment reminder landing in his own inbox or addressed to a customer who doesn't exist. The invoice-chase skill, part of Anthropic's small-business plugin, notes that some QuickBooks setups include internal billing accounts or test records in accounts receivable, the list of money customers owe.

Two checks come before any drafting. The skill tells Claude to filter out customers whose email domain matches the owner's domain. It also tells Claude to flag any customer name containing "Test," "Internal," or "Demo." The treatments differ: a domain match is filtered out, while a name match is flagged.